**Why not `nohup python sweep_runner.py > out &`**

The command below is one that Anthropic's eval-audit-and-sweep skill ("Picking the Right Model" workshop) warns against using to launch the tau2-bench sweep runner from a shell-out tool:

```bash
nohup python sweep_runner.py > out &
```

The trailing `&` makes the shell fork and return exit 0 immediately. That shows up as a "background task completed" notification the instant the sweep starts, and it can look identical to a real completion.